**Enterprise Frontier Safeguards and the AWS account link on Bedrock**

Enterprise Frontier Safeguards, like zero data retention (ZDR), changes how an AWS account is linked for user profiles on Amazon Bedrock. The link joins the account to the organization that creates the profiles attributing Claude requests to end customers. If you want either option for an account, the link always starts from AWS, and your Anthropic account team can tell you how. Accounts that need neither are linked from the Verification Portal, after which you report the linked accounts to the account team.